**Fewer if-statements around request building**

Priya writes a Java tutoring app that calls Claude. Her request code is full of branches that skip a setter whenever a value is missing, and she keeps a helper that patches raw JSON into the outgoing body.

The Anthropic Java SDK addressed this in version 0.1.0-alpha.7 on 2025-01-14. That release allowed passing null or an optional value for nullable fields, meaning fields that may be null. It allowed setting arbitrary JSON for top-level body params, the outermost fields of the request body. It also exposed getters for the `JsonField` of body params, so code can read those fields in their `JsonField` form.

Priya moves to 0.1.0-alpha.7 and trims her branches and her patching helper. She also handles that release's breaking change, which switched query params objects to `QueryParams`.